**Review Session Changes (Claude Code VS Code extension)**

Review Session Changes opens a read-only diff tab showing the files Claude edited in the current session of the Claude Code VS Code extension. The tab is not a complete record: it omits some files, such as those changed only by shell commands. The command requires v2.1.334 or later. It isn't available in terminal mode, the setup in which the Claude icon opens the CLI instead of the chat panel.